**Q: Aren't skills and connectors in Claude Cowork basically two names for the same thing?**

They do different jobs. A connector links one of your apps or services, such as Slack or Google Workspace, to Claude so that it can retrieve data from that app and take actions inside it. A skill is an instruction set that Claude loads dynamically to perform better on a specialized task.

To choose, look at what is missing. If Claude Cowork can't reach the tool where your data lives, you need a connector. If it has the material but needs guidance on a specialized kind of work, a skill fits. Many connectors aren't usable until each user links their own account, so you may have to authenticate first.